**Questions piling up during a staged launch**

Omar coordinates enablement at a media company that is opening Claude Design to one group at a time. Colleagues keep asking when they get access, and complaints about an off-brand button style arrive in scattered private messages.

Anthropic's recommended practices for rolling out Claude Design on Team and Enterprise plans address both problems:

- Announce each phase clearly so that people know when their turn is coming.
- Consider running a short training session or office hours during the early phases.
- Establish a feedback channel for improvements to the design system, which keeps projects true to the brand, typography, color palette, and component patterns.
- Share examples of creative uses of Claude Design internally to help foster creativity.

Omar can publish the phase schedule first, then direct the button complaints to the new feedback channel.